**A style guide sent in full, used in part**

An editing assistant on the Claude API includes an entire house style guide in each prompt, yet a typical request touches only the chapter on, say, citations. Paying for the full guide every time is avoidable by moving it behind a tool or skill. After the change, run the eval and inspect the failures: if they cluster on cases decided by rules that now require a lookup, the move has backfired. It is equally unsuitable for an assistant that draws on most chapters per call.